A script that asks for yesterday's figures at 00:30 UTC with a Claude for Government tenant usage key (beta) gets a 400 error, because yesterday can be read only from 01:00 UTC today. The current UTC day is treated differently: the Analytics API leaves it out of any range that includes it. These keys read whole days only, so the range boundaries are midnights in UTC, such as `starting_at=2026-10-01T00:00:00Z` and, optionally, `ending_at=2026-11-01T00:00:00Z`. The bucket parameter, `time_bucket_width`, can be left out, and its only accepted value is `1d`.